**Q: I'm new to S&P Global's plugin in Anthropic's financial-services repo. What is the earnings preview report supposed to look like when it's finished?**

The earnings-preview-beta skill, part of S&P Global's partner-built plugin in the anthropics/financial-services repository, includes a report template for an earnings preview of a single company. The output is an HTML report whose charts are drawn with Chart.js, a JavaScript charting library. The template aims for 4-5 printed pages, and the appendix comes on top of that count. Arial Narrow is the font for body text, headings, tables and charts alike. Emojis are banned everywhere, including headings, tables, chart labels and body text, because the template treats the report as a professional research document.